**A chart with a wrong number in an incident thread would be bad. What is Claude told to check before posting one under the claude-tag-oncall plugin?**

The plugin's charts reference calls for an adversarial re-derivation before anything uploads, worked from the raw rows and not from the chart. Five things are checked. Every headline number is derived again. Every coloured interval or gap must map to a stated problem, and every stated problem must map to a coloured interval or gap. The breakdown must sum. One timezone must run throughout. Finally, the caption's takeaway must be entailed by what the picture shows.